**Q: When I run an MCP prompt in Claude Code, does the prompt itself book the room? I'm fuzzy on what happens after I hit Enter.**

The prompt function only produces text. Say your MCP server has a prompt (a saved message) called `book_team_meeting`, plus the tools `find_available_rooms` and `book_room`. You pick the prompt in Claude Code and type `2027-03-01`.

First, the MCP server calls `book_team_meeting` with that date, and the function returns the full request, starting "Find an available room for eight people at 9:00 a.m. on 2027-03-01." Next, Claude Code puts that text into the conversation as if you had typed it yourself. Claude can then call the server's tools, `find_available_rooms` and `book_room`, to find the room and book it.